`EMAIL` is the HubSpot Email engagement type, and the `crm-autopilot` skill in Anthropic's Small Business plugin logs one on its email path. The skill sets `hs_email_subject` to the thread subject and `hs_timestamp` to the time of the latest message. Into `hs_email_text` it puts a summary, not the full thread. The engagement is associated with the contact or contacts and with the deal.